**Q: I sent an identical prompt to Claude Sonnet 4.5 and Claude Sonnet 5.6, and the token count jumped by nearly a third. Is something broken?**

That's expected. The same text comes to about 30 percent more tokens on Claude Sonnet 5.6 than on Claude Sonnet 4.6, Claude Sonnet 4.5 or Claude Sonnet 4. Text that counted as 1,000 tokens before would count as roughly 1,300.

Against those three Sonnet models, Claude Sonnet 5.6 charges less per token, so a cost estimate has to combine the lower rate with the larger count. Comparing rates alone overstates the saving.

Claude Haiku 4.5 is a different case. Moving from it brings the same increase of about 30 percent in tokens, and the price per token on Claude Sonnet 5.6 is higher as well.